# Exercise: put a shuffled Claude Managed Agents script back in order

Claude Managed Agents is a beta feature (beta header `managed-agents-2026-04-01`). This exercise uses the Anthropic Python SDK against the Claude API. An *agent* holds the model, system prompt and tools, an *environment* configures where sessions run, and a *session* is a running agent instance inside an environment.

Arrange these six fragments in the sequence that a first run follows.

- **A.** `client.beta.sessions.events.send(session.id, events=events)`
- **B.** `client.beta.sessions.create(agent=agent.id, environment_id=environment.id, title="Quickstart session")`
- **C.** `from anthropic import Anthropic`, then `client = Anthropic()`
- **D.** `for event in stream:`
- **E.** `client.beta.agents.create(...)` and `client.beta.environments.create(...)`
- **F.** `with client.beta.sessions.events.stream(session.id) as stream:`

## Answer: C, E, B, F, A, D

C leads because every other call hangs off the client. All four namespaces sit under `client.beta`: `agents`, `environments`, `sessions` and `sessions.events`.

E precedes B, since a session points at an existing agent through `agent=agent.id` and at an existing environment through `environment_id=environment.id`. B in turn yields `session.id`, which both A and F take as their first argument.

F comes before A. The stream is opened first, the message is sent from within the `with` block, and the loop in D then reads events as they arrive.

```python
events = [
    {
        "type": "user.message",
        "content": [{"type": "text", "text": "Write a script that sorts a list of names."}],
    },
]

with client.beta.sessions.events.stream(session.id) as stream:
    client.beta.sessions.events.send(session.id, events=events)
    for event in stream:
        if event.type == "session.status_idle":
            break
```

## Follow-up question

*What shape does a user turn have?* It is one item of the `events` list, typed `user.message`, and its `content` is an array of blocks such as `{"type": "text", "text": "..."}`. The `session.status_idle` check ends the loop once the agent has finished.